**Worked example: matching four HubSpot tasks to skills**

Suppose an analyst has added the HubSpot Skills - Automations.app plugin from the Claude marketplace and has four tasks for a HubSpot review. Each task can be matched to one of the plugin's Agent Skills by comparing it with the skill's description in the listing.

*Task 1: work out how to pull CRM records through the API.* The skill for this is `hubspot-crm-api-readiness`. It plans read-only data pulls from the HubSpot CRM (customer relationship management) API. The plan addresses object associations, property selection, pagination, and limits. Its described job is planning, and the pulls in its scope read data without changing it.

*Task 2: review the forms that collect leads.* Here the analyst turns to `hubspot-forms-and-lead-capture`, which audits HubSpot forms. The same audit covers lead capture conversion, consent fields, and campaign source mapping.

*Task 3: find out why a marketing email drew few clicks and many unsubscribes.* This fits `hubspot-email-performance`. Clicks and unsubscribes are two of the four things that it diagnoses in HubSpot marketing email. The other two are delivery and downstream conversion, which is conversion that follows the email.

*Task 4: assess the sales forecast.* The analyst selects `hubspot-deals-and-forecast`, which analyzes HubSpot deal pipelines and forecast categories. Stage aging, win rates, and amount quality are also part of its analysis.

The listing gives each of these four skills a different verb: the API skill plans, the forms skill audits, the email skill diagnoses, and the deals skill analyzes.